# How to run the phase 3 app in How We Claude Code

The How We Claude Code workshop, in the `how-we-claude-code/` folder of Anthropic's anthropics/cwc-workshops repository on GitHub, includes a runnable project called `phase-3-verify`. It is a todo app built with Vite and React, and it demonstrates a verifiable component architecture. It is separate from the bill-splitting app that the workshop's earlier phases specify and design.

**Before starting.** The repository holds materials from Code with Claude workshops run by Anthropic. This workshop is a sample that is not maintained, and contributions are not accepted.

**Step 1: install and start the app.** From the workshop folder, move into the project, install it with `bun`, and start the development server:

```sh
cd phase-3-verify
bun install
bun run dev
```

**Step 2: open the app and the dashboard.** The app is served on http://localhost:5199. The dashboard is at the path `/verify`.

**Step 3: run the verification matrix.** This command runs the matrix headlessly, which means without a visible interface:

```sh
bun run verify
```

**Step 4: run the type check.** Type checking has a command of its own:

```sh
bun run typecheck
```

**Further reading.** The full design write-up is in `phase-3-verify/README.md`, and `phase-3-verify/docs/verification.html` gives an in-depth tour of how the verification system works.